`read_call_count`, `write_call_count` and `unclassified_call_count` are null, never 0, when the read/write split is not enabled for the organization or the day predates 2026-05-29. They belong to Get Connector Usage (`GET /v1/organizations/analytics/connectors`), a beta Claude API endpoint for Claude Enterprise organizations with a `read:analytics` key. For a total over several days, sum the per-day values, but treat any window that extends before 2026-05-29 as null rather than adding only its covered days. Rollup mode, using `starting_date` and `ending_date`, applies both rules server-side.